**Go developer here. I sized `MaxTokens` for the reply length, as I always have, and now tough questions come back with no reply. What changed?**

Thinking shares that limit. In the Claude Messages API, the reasoning Claude does before answering counts toward `max_tokens`, and long thinking can consume the whole allowance before the answer begins. The field is `MaxTokens` in the Go and C# SDKs, `maxTokens` in PHP, and `.maxTokens()` in Java.

There are two fixes. Raise the limit so that it covers reasoning plus answer, or lower effort, the setting for how readily and deeply Claude thinks. A further option is Resumable Messages, a beta feature that lets Claude continue the same reasoning in another request.